**Incident review: the session that had only one tool**

*Setting.* A team runs a reporting agent on Claude Managed Agents (beta). The agent has several tools and no skills. An engineer wanted one session to have one additional tool, and correctly reached for the `agent_with_overrides` form of the `agent` parameter, which exists so that a single session can get an extra tool or a different model without the agent being versioned.

*What happened.* The override's `tools` array contained only the new tool, and the session ran with that one tool alone.

*Cause.* The engineer expected the array to be added to the agent's list. Overrides are never merged with the agent's configuration: a value replaces the agent's value in full. A `tools` override therefore has to spell out the complete set, meaning the agent's existing tools plus the new one.

*Reach of the mistake.* One session was affected. An override leaves the agent resource untouched and creates no agent version, so the other sessions built on the same agent kept their full tool lists.

*A second surprise.* While investigating, the engineer tried `"tools": []` on two agents to see the clearing behavior. On the reporting agent, the empty array cleared the field. On a different agent that has skills, the same request returned a 400 error, because skills require the `read` tool and `tools` can't be cleared while the session's effective `skills` (the inherited or overridden list) is non-empty.

*Actions.* The team's helper for session creation now builds the whole tool list before sending a `tools` override, and it omits the field altogether when the agent's tools should simply be inherited.